A logistics developer runs a nightly Python job that has Claude summarize shipping exceptions. When the API is slow, the job hangs, so she has wrapped each call in her own timer and now wants proper control over waiting and retrying.

The Python Agent SDK (`claude-agent-sdk`) does its work through a Claude Code CLI subprocess, and that subprocess reads environment variables that govern API timeouts and stall detection. She supplies them, with string values, in the `env` field of `ClaudeAgentOptions`:

```python
from claude_agent_sdk import ClaudeAgentOptions

options = ClaudeAgentOptions(
    env={
        "API_TIMEOUT_MS": "120000",
        "CLAUDE_CODE_MAX_RETRIES": "2",
        "CLAUDE_ASYNC_AGENT_STALL_TIMEOUT_MS": "120000",
    },
)
```

Here each request attempt waits up to 120,000 milliseconds for response headers, API retries are limited to two, and the stall watchdog for subagents is set to 120,000 milliseconds.